**Workload Identity Federation: authenticating to the Claude API without static keys**

Workload Identity Federation, abbreviated WIF, is Anthropic's way of letting software authenticate to the Claude API without a static key. Anthropic's changelog lists it under the API account type. It works by substitution: the long-lived API key is swapped out, and short-lived tokens from the user's own identity provider take its place.

The tokens are OIDC tokens, and they come from the identity provider that the organization already runs. A workload, meaning the program or automated job that calls the Claude API, authenticates with one of these short-lived tokens instead of a permanent key. Anthropic describes the result as having "no long-lived API key to store, rotate, or leak." Each of the three verbs names something that applies to a static key: it has to be kept somewhere, it gets rotated, and it can be exposed. Under WIF there is no long-lived key for any of these to apply to.

The feature is not limited to part of the API. WIF covers all Claude API endpoints, and that coverage includes reaching those endpoints through the SDKs and through Claude Code. A workload built on one of the SDKs and a session in Claude Code both fall within its scope.